Handing an agent a link and expecting its built-in tools to retrieve the page works on the Claude API and Claude Platform on AWS, but not on Amazon Bedrock. Of the eight built-in tools in Claude Managed Agents, a beta product, Amazon Bedrock omits both that deal with the web. One is `web_search`, for finding information online. The other, which retrieves content from a URL, is the web fetch tool, named `web_fetch`.